A product manager returning from leave types, "What did we decide about the API migration timeline?" and is curious how one sentence can reach chat, the wiki and the task tracker. The search-strategy skill in Anthropic's enterprise-search plugin lays out three steps for this, which it calls query decomposition.

First, Claude is told to identify the query type; her question matches the Decision type. Second, it extracts the search components, such as keywords and constraints. Third, it generates one or more targeted sub-queries for each available source. The skill's own example for this question, where names beginning with `~~` are placeholders for the connected tools, is:

```
~~chat:  "API migration timeline decision" (semantic) + "API migration" in:#engineering after:2025-01-01
~~knowledge base: semantic search "API migration timeline decision"
~~project tracker:  text search "API migration" in relevant workspace
```